**Q: Routing is for an older revision than the one we're quoting. Why won't data-consolidate strip the revision and join it?**

Stripping the revision to make the routing join would price the new revision on the old one's operations. The `data-consolidate` skill in the Claude for Manufacturing plugin calls this finding a *routing revision mismatch* (class 4 of its eight mismatch classes): a routing written for a different revision from the one being quoted or held as current. For routings, class 4 has no automatic fix.

The skill names a second routing finding separately. A routing for a part that the item master does not hold is an orphan (class 1), reported as *routing with no matching part*. Both are detailed in `reference/mismatch-classes.md`.